**Q: My pull request got no inline findings from Claude, only a short note, and the check says "Code review found no issues." Did it break, or is my code clean?**

That is the expected output when a review has nothing to report. In Code Review, Claude's GitHub pull request review feature for Team and Enterprise plans, every review leaves a check run named **Claude Code Review**. When that check run's title reads **Code review found no issues**, a note is posted on the pull request in place of findings.

Don't read it as proof that your code is clean, though. Code Review uses AI and may miss bugs, security vulnerabilities, or other issues, so a result with no findings doesn't mean the code is error-free or secure.